**Q: Why would an ad skill care about HubSpot or QuickBooks? Those aren't ad platforms.**

They show what happened after the ad. The ad-manager skill in Anthropic's Small Business plugin lists HubSpot as optional but high value, because it supplies leads by source and deals closed by source. The skill calls these "the truth check on platform claims": they let Claude compare what an ad platform says it produced with what the business recorded. QuickBooks, Shopify and Square are also listed, as optional, and what Claude pulls from them is the revenue actually collected in the period. All four are optional, and HubSpot is the one the skill singles out as especially useful.